**The ip-legal closing note on setup time**

The closing note of the cold-start-interview skill, in the ip-legal plugin of Anthropic's claude-for-legal repository, makes a claim about how the practice profile matures. The practice profile is the document the interview writes about the user's IP practice. In the note's words: "Ten minutes of setup gets you a working profile. A month of use gets you one that reads like you wrote it yourself." The skill has Claude deliver this after the profile has been written.